DPIA MANDATORY is one of four classifications, alongside PROCEED, PIA REQUIRED and STOP, in the use-case-triage skill of Anthropic's claude-for-legal privacy-legal plugin. It means that a regime-mandated data protection impact assessment (DPIA) is required. The skill assigns it, or the equivalent regime-specific mandate, if any applicable regime's mandatory assessment trigger is met. That outcome holds regardless of the house trigger, the team's internal criteria for requiring a privacy impact assessment.